The collections database of a natural-history museum sits behind an MCP server in the museum's Kubernetes cluster. The developer of its audio-guide app wants Claude to answer visitor questions from that data, and she would like one packaged install instead of assembling the connecting pieces herself.

MCP tunnels on Claude Platform fit this case, and Anthropic ships a Helm chart for running them on Kubernetes. The chart lives at this address:

```
oci://us-docker.pkg.dev/anthropic-public-registry/charts/mcp-tunnel
```

Installing it puts the entire tunnel stack into the cluster as a single Deployment and attaches that Deployment to a tunnel. Access comes first, though: MCP tunnels on Claude Platform are in research preview, so she has to request access at claude.com/form/mcp-tunnels before she can try them.